**Seeing which laws are coming and when**

A company that wants to know which upcoming laws and regulations will affect it can get them on a timeline organized by topic, each scored for business impact and each linked to the official source behind it. The input is a description of the company's activities and the places where it operates. Anthropic offers this in Claude for legal teams as a legal artifact, a ready-to-use template, headed "Track what's coming and when."